**Q: If a continue request rejected my async tool result, why would a create request with the same result do any better? It's still a thread.**

Because the two request types accept different things. On a Messages API message thread (beta header `message-threads-2026-08-12`), a continue request adds new messages to a conversation the server already stored, and it can return a 404 `thread_not_found` when that thread has expired or doesn't take late results. A create request, marked `"thread": {"type": "create"}`, sends the full conversation from your own copy, and it accepts every async tool result that a request without `thread` accepts. Any result that is valid outside a thread is therefore valid in the replay. That guarantee covers the create request only: later continue requests on the new thread can still return the 404.